Priya runs the servers for a small logistics company that hosts its own monitoring stack. She already works in Claude Code and wants it to see her dashboards, metrics and alerts, but she is unsure which marketplace listing suits a Grafana that her team operates itself.

The listing that fits is the Grafana (self-hosted) plugin, found in the Claude marketplace at claude.com/marketplace/plugins/grafana-mcp. It is meant for self-hosted Grafana, or for any Grafana that has a service-account token. Through the Grafana MCP server, which runs locally in Docker, the plugin gives access to dashboards, Prometheus, Loki, alerting, incidents and OnCall. Priya's setup qualifies because her Grafana is self-hosted. She will need Docker and a service account token to use it.